**Briefing: ModelMancer in the Claude marketplace**

ModelMancer is a plugin with a listing in the Claude marketplace on claude.com, at the address https://claude.com/marketplace/plugins/modelmancer. The listing sums up its purpose in a single sentence: "Picks the right Claude model and effort for every task and helper agent: best quality at the lowest cost, learning from your outcomes."

That sentence carries several claims, all of them the listing's own. The first concerns what the plugin chooses, which is two things: the Claude model that handles a piece of work, and the effort applied to it. The second concerns scope. The choice is said to cover every task and also every helper agent, so the selection is not limited to the main task that a user starts. The third names the goal, which pairs the best quality with the lowest cost. The fourth says that ModelMancer learns from the user's outcomes, meaning the results of the user's own work.

Under the heading "What's included", the listing shows exactly one component. Its name is `register.ts`, and the listing labels its type as a hook. No other component appears in that list, so the model and effort selection that the listing describes comes in a plugin whose listed contents are this one hook. The page also carries an "Add to Claude" link, which opens in a new tab.